**Q: If I set only the type `multiagent_20261001` on a new Claude Managed Agents agent, what's on and what's off?**

Subagents and workflows are on, and the advisor is off. In the beta Create Agent endpoint (POST `/v1/agents`, `anthropic-beta: managed-agents-2026-04-01`), this `multiagent` type has three independent members. `advisor` (a model the primary thread can consult) defaults to disabled, while `subagents` (spawning session threads) and `workflows` (starting workflow runs) default to enabled. Set each with `type: "enabled"` or `type: "disabled"`:

```json
"multiagent": {
  "type": "multiagent_20261001",
  "subagents": {"type": "enabled"},
  "workflows": {"type": "disabled"}
}
```

Any object that you send must include its `type`.